**Claude Code 2.1.176: session titles, footer links and Bedrock credentials**

Claude Code 2.1.176 began generating session titles in the language of the conversation, with the `language` setting available to pin a specific language. It added `footerLinksRegexes`, a setting for regex-matched link badges in the footer row that is configurable via user or managed settings. Bedrock credential caching improved too: credentials from `awsCredentialExport` are cached until their `Expiration` instead of for a fixed 1 hour.